**Help Desk Thread: Piping a Key Into an Agent Creation Command**

**Request.** I use `ant`, the Claude API's CLI, to create an agent. I keep the agent definition in a YAML document that I normally pass on standard input. Now I want to supply the API key with `--api-key-stdin` as well. Can both share the pipe? I also can't find a plain `agents` resource, and I assume I must add a beta header by hand.

**Reply.** Those are three separate matters.

The pipe cannot be shared. `--api-key-stdin` consumes everything on standard input, and `--auth-token-stdin`, its counterpart for a bearer token, does likewise. When you use either one, express the request body through flags.

Agents are a beta resource, so the name is `beta:agents`. Sessions, deployments and environments sit under the same prefix, and deeper resources chain on with more colons, such as `beta:sessions:events`.

You don't need to add the header. A command in the `beta:` namespace sends the `anthropic-beta` header that suits its resource automatically.

With the key stored in `key.txt`, the command looks like this:

```bash
ant beta:agents create \
  --name "My Agent" \
  --model '{id: claude-opus-5-6}' \
  --api-key-stdin < key.txt
```

**Follow-up.** Then what is `--beta` for?

**Reply.** `--beta <header>` replaces the default header. Opting into a different schema version is one reason to use it. If the default serves you, leave the flag out.